**Q: I added a few Claude Desktop settings to a policy in our Claude apps gateway config and now it won't start. What in the `desktop` block can kill boot?**

Look for these in any `desktop` block under `managed.policies` in `gateway.yaml`. One is a key the gateway recognizes with a value Claude Desktop would reject or silently drop, such as an empty value. Another is a legacy alias of a current key.

A third cause is setting something the gateway computes itself: the inference connection, the model list, or the OTLP telemetry relay. Those have their own homes. Configure inference through `upstreams`, the model list through `models`, and the relay through `forward_to` in the `telemetry` section.

Other boot failures exist too, including likely typos and, from Claude Code v2.1.300, any key starting with `selfHosted`.